Aiko is a solutions architect who is often asked to fix a few technical paragraphs in her company's bids. She already spends her day in Claude and dislikes polishing text there only to paste it into another application afterward.

If her company has an active Loopio subscription, the Loopio plugin for Claude removes that extra step. Loopio is an RFP and proposal response platform, and its Claude Marketplace listing says that users can "Refine answers and save them to project entries directly from Claude." The listing files this under "Respond Easily" and explains the idea as "Meet your experts where they are." Aiko can rework an answer in her conversation with Claude and then save the finished version to the Loopio project entry from the same place.